**Reference sheet: the 24 tools of the FMP plugin for Claude**

FMP, a financial market data plugin for Claude, lists 24 tools. They are given here with the exact spelling and capitalization of the marketplace listing, in its order:

1. `ESG`
2. `Fundraisers`
3. `analyst`
4. `calendar`
5. `chart`
6. `commitmentOfTraders`
7. `commodity`
8. `company`
9. `crypto`
10. `directory`
11. `discountedCashFlow`
12. `earningsTranscript`
13. `economics`
14. `etfAndMutualFunds`
15. `forex`
16. `form13F`
17. `indexes`
18. `insiderTrades`
19. `marketHours`
20. `marketPerformance`
21. `news`
22. `quote`
23. `search`
24. `secFilings`

Only the first two names, `ESG` and `Fundraisers`, begin with a capital letter. The other 22 start in lowercase, and names built from several words capitalize the later ones, as in `discountedCashFlow` and `commitmentOfTraders`.

Several names echo the areas that FMP covers, which are stocks, ETFs, crypto, forex, commodities, SEC filings, economic indicators and more. The tools `crypto`, `forex`, `commodity`, `etfAndMutualFunds`, `secFilings` and `economics` each resemble one of those areas by name, while no tool is called "stocks."

Other names recall the tasks that users can carry out with the plugin. Those tasks include looking up company fundamentals, pulling financial statements, screening stocks, reading earnings transcripts, and tracking insider and congressional trades. The names `company`, `earningsTranscript` and `insiderTrades` are the closest matches in wording.